A credential of the form `sk-ant-oat01-...` is what you give the worker that serves a Claude Managed Agents environment of type `self_hosted`. To get one, open the environment's page in the Console and generate it there. This credential is called the environment key, and the worker process that runs tools on your side receives it as `ANTHROPIC_ENVIRONMENT_KEY`.